**Side panel and full screen for MCP Apps**

The side panel and full screen are the two larger areas in which Claude can show an MCP App when the conversation is too small for it. On the web and in Claude Desktop, the side panel sits next to the conversation and leaves it visible, while full screen fills the chat area. A dashboard built as an MCP App, for example, can stay open beside the conversation as the user continues to chat with Claude. The side panel isn't available in every organization or conversation.